Developers may compute proofs themselves from the hash tiles of the Access Transparency transparency log, a beta Compliance API feature, since the proof endpoints are only a convenience. Doing so takes exact algorithms for hashing entries into a Merkle tree, for proving that one event is included, and for proving that a newer checkpoint (a signed commitment to all entries) is consistent with an archived one. All three are specified in RFC 9162, available at https://www.rfc-editor.org/rfc/rfc9162.